**What does the compose-outreach skill in the Common Room plugin personalize from if Common Room has almost nothing on my prospect?**

It turns to web search. The Common Room plugin is a partner-built plugin in Anthropic's knowledge-work-plugins GitHub repository, and its compose-outreach skill drafts emails, call scripts and LinkedIn messages from Common Room signals. The skill describes a sparse target as one with no activity, no scores and no Spark, the Common Room research whose summary gives a contact's persona, background and influence signals. In that situation the skill tells Claude that "web search becomes the personalization source." This reverses the usual order: when Common Room returns strong signals, the skill has Claude use them and skip web search.